Anthropic's C# SDK ships through NuGet under the package name `Anthropic` and gives applications written in C# convenient access to the Claude API. It also comes with `IChatClient` integration. One command adds it to a .NET project:

```bash
dotnet add package Anthropic
```

The library requires .NET Standard 2.0 or later. The package name refers to Anthropic's official SDK from version 10 onward.